**One turn, several requests**

With Resumable Messages, a beta feature of the Claude API, a single turn is not always a single request. A response can end before the turn is finished, and a later request carries a resumption token to continue it. Much of the feature's behavior follows from that structure.

Billing is the first consequence. The feature has pricing rules of its own that govern how the requests making up a turn are charged. Retries count as well: the API bills each retry that it serves, and a retry can run server tools a second time.

The response format is the second. Resumable Messages comes with its own response fields, stop reasons and stream events. One visible example is a stream delta marked `replayed: true`. A client that already displayed that output skips the delta on screen, yet still uses every delta when it assembles the block.

Combining the feature with other parts of the platform brings further rules, covering the SDK, tools, message threads and the Message Batches API. On a message thread, for instance, a continue request from a paused response that has no token and empty `messages` fails with a 400 error whose code is `resumption_token_required`.

Refusals are handled inside the same framework. If a turn is refused, fallback allows another model to take the turn over. A fallback credit token is a separate thing, because it comes from a request made without Resumable Messages. Its retry is sent without `resumption` too, and a request with a fallback credit token but no resumption token receives `resumption_token_required`.

The beta uses the header `resumption-2026-10-08`. On Amazon Bedrock it is not available in AWS GovCloud, and on bedrock-runtime it works through InvokeModel only, not Converse.